**How to deploy to Hostinger from Claude Code with Hostinger Connector**

Hostinger Connector is a Claude marketplace plugin for working with Hostinger services from Claude Code. These steps cover a first deployment.

**1. Skip local setup.** The plugin talks to Hostinger's remote MCP server, so your machine needs no Node.js, no npm and no local server for it.

**2. Authenticate.** There are two ways in. You can sign in through your browser with OAuth the first time you use the plugin. As an alternative, you can get a token from hPanel and set it as `HOSTINGER_API_TOKEN`.

**3. Check that your project is a supported type.** The plugin's listing names these one-prompt deployments:

- static sites
- Node.js apps, which are built on Hostinger
- full WordPress site imports
- WordPress plugins and themes
- static and PHP sites on the Agency Plan

Note the condition on the last item: PHP sites are listed together with the Agency Plan.

**4. Say what you want in plain words.** The plugin has no commands to memorize. Its listing says that you describe the goal and Claude picks the right tool or deployment skill. Two of the listing's suggested prompts start deployments:

```
deploy my static site to Hostinger
```

```
deploy this Next.js app to example.com
```

The same conversational approach applies outside deployments. The listing also suggests "create an A record pointing example.com to 1.2.3.4" and "show VPS metrics for the last 24 hours".